**`invoice_collection_method_updated` (Compliance API)**

`invoice_collection_method_updated` is an activity type in the Compliance API feed at GET `/v1/compliance/activities`, returned as an `InvoiceCollectionMethodUpdated` object. It records that the invoice collection method was changed. The method now in effect is given by `new_collection_method`, an optional string that can be null. `charge_automatically` and `send_invoice` are examples of its values.